Priya writes classroom software for Windows and wants three of her own functions triggered by a Zoom call's progress: one as it joins, one once it is underway, and one when it is over. Her question is where to plug them in.

The partner-built Zoom plugin in Anthropic's knowledge-work-plugins repository offers a `MeetingServiceEventListener` template in its Windows Meeting SDK reference. Its constructor accepts three function-pointer callbacks, in the order `onJoined`, `onEnded`, `onInMeeting`, and stores each in a member:

```cpp
MeetingServiceEventListener::MeetingServiceEventListener(
    void (*onJoined)(),
    void (*onEnded)(), 
    void (*onInMeeting)()
) : onMeetingJoined(onJoined), 
    onMeetingEnded(onEnded),
    onInMeetingCallback(onInMeeting) {}
```

All three are dispatched from one method, `onMeetingStatusChanged(MeetingStatus status, int iResult)`, which switches on `status` and calls the matching pointer if it is non-null. Because the three parameters share one type, Priya has to keep the argument order right: ended comes second and in-meeting third.